`"resources": "dynamic"` marks the entry of a dynamically generated skill in SEP-2640, the Model Context Protocol (MCP) Skills Extension (Final, created 2026-04-23). The files of such a skill are discovered through `resources/directory/read`, on servers that declare `directoryRead: true`. That listing does not supply the integrity missing from the entry. The skill offers no content integrity, it cannot be content-bound (have an approval tied to its content), and a host MAY decline to load it.